The AWS details of a CMEK external key config appear together in one nested object when the Claude API returns the config. In an AWS example, the KMS key ARN `arn:aws:kms:us-east-1:111122223333:key/abcd1234-5678-90ab-cdef-000011112222` is under `kms_arn`, the IAM role ARN `arn:aws:iam::111122223333:role/anthropic-cmek` is under `role_arn`, and `us-east-1` is under `region`. A `"type": "aws"` entry sits beside them. That nested object is the `provider_config` field of the `ExternalKey` object.